**Design note: auditing an agent's tools for Claude Sonnet 5.6**

An agent built on the Messages API needs its tool layer checked before it calls `claude-sonnet-5-6`. The audit splits into work every team does and work tied to the model being replaced.

*From any starting model.* An agent on an earlier version of the computer use tool moves to the computer use toolset. An MCP server that the API rejects gets a new name. Tools dropped partway through a conversation are removed with `tool_removal` blocks, and agents that clear tool results get tested.

*Tool choice.* Forced tool use is replaced by `auto` plus strict tools for agents leaving Claude Sonnet 5, Sonnet 4.6, Sonnet 4.5, Sonnet 4, Haiku 5.5, or Haiku 4.5. The Sonnet 5.5 path has no such step.

*Advisors.* Agents leaving Sonnet 5.5, Sonnet 5, Sonnet 4.6, Haiku 5.5, or Haiku 4.5 swap out any advisor that Claude Sonnet 5.6 rejects. They should expect the advice to arrive encrypted.

*Older code.* Agents from Sonnet 4.5, Sonnet 4, or Haiku 4.5 recheck how they parse tool input and drop beta headers that Claude Sonnet 5.6 doesn't need. One example is `interleaved-thinking-2025-05-14`, since adaptive thinking on this model runs between tool calls automatically. Another is `fine-grained-tool-streaming-2025-05-14`, replaced by `eager_input_streaming: true` on each user-defined tool that needs it; the header returns a 400 error alongside a computer use or browser use toolset.

*Sonnet 4 only.* These agents also update their text editor and code execution tools and handle the context window stop reason.